**Q: I'm a photographer and pretty new to the technical side of running a site. Can I stop my photos and video clips from turning up when Claude searches the web?**

Yes, and robots.txt is the tool for it. A robots.txt file holds rules telling bots which parts of your site they may crawl. Anthropic's search partners only index images and videos that their bots are allowed to crawl, so adding robots.txt rules that block your media files keeps those bots from accessing them. This method applies to images and video specifically. For other kinds of content, use an option that covers all content types, such as removing it from your site, password-protecting it, or disallowing Anthropic's bots.